Time spent with the people who build the models can, in Anthropic's view, help a founder see where those models are going, choose where to differentiate, and tackle early obstacles sooner. The obstacles Anthropic names are the difficulty of knowing what will distinguish a product when anyone can build fast and the models underneath keep improving, the cost of getting started, and the work of finding and setting up the right tools. Anthropic gave this reasoning on October 6, 2026 as the reason it created Claude Startups, its program for founders building companies on Claude.